**True or false? Five claims about Claude API beta names**

A beta name is the value placed in the `anthropic-beta` header to enable an experimental Claude API feature. Judge each claim before reading its answer.

**1. The date in `managed-agents-2026-04-01` should be updated to the day the request is sent.**
False. In the usual pattern, `feature-name-YYYY-MM-DD`, the date shows when the beta was released. It is a fixed part of the name.

**2. Every beta name ends in a date.**
Not guaranteed. `mcp-tunnels-2026-06-22` does, and names typically do, but the pattern is a convention and not a rule.

**3. Knowing a feature's name and release date is enough to assemble its beta name.**
False. An assembled string may differ from the real one, and an invalid name earns a `400` error. Copy the exact name from the feature's documentation.

**4. "Unexpected value(s) ... for the `anthropic-beta` header" proves that the name is wrong.**
False. A wrong name is one of two causes. The Claude API sends that message as well when the beta exists but the caller's organization has no access to it.

**5. The error message proposes what to do next.**
True. It ends with "Please consult our documentation at platform.claude.com/docs or try again without the header." The first suggestion confirms the name. The second removes the opt-in, so the beta feature is not enabled for that request. Some beta APIs, such as `/v1/tunnels`, require their feature-specific header on every request, so dropping the header is no way forward on those endpoints.